**Finding out what a server offers without guessing**

Priya builds a desktop assistant that connects to whatever Model Context Protocol (MCP) servers her users add. She keeps a hand-written table of which server speaks which protocol version and supports which features, and the table is always out of date.

The mechanism designed for her problem is the `server/discover` RPC. It was introduced by SEP-2575, "Make MCP Stateless", a Standards Track proposal created 2025-06-18. Discovery gives a server a standard way to advertise its supported protocol versions, its capabilities and other metadata, so a client can adapt to each server implementation. Priya's client can send a request whose method is `server/discover` and read the answer instead of consulting her table.

SEP-2575 has Final status and is preserved as a historical record. It does not reflect later protocol changes, so Priya should confirm the requirements in the current MCP specification and its changelog.